A wholesale bakery's ordering agents run on three machines: a developer's Mac with Docker Desktop, a test box with rootless Docker, and a production host with ordinary Docker. The team wants one checklist for handing the server the key that signs its agents' tokens.

For agent identity on a Docker Compose stack of self-hosted Claude Managed Agents, the first item depends on the archive. If it has a `compose` directory, the key's directory moves there:

```bash
mv agent-identity compose/agent-identity
```

The ownership change depends on the machine. It's run in the directory that holds `agent-identity`, and it's skipped on Docker Desktop on macOS and on rootless Docker, so only the production host needs it:

```bash
sudo chown -R root:root agent-identity
```

After the `docker-compose.yml` and settings file edits, every machine finishes with `docker compose up -d` from the Compose file's directory, in place of a restart.